Drafting a savings memo for a knitting-pattern explainer, a developer writes "caching could save up to $90 a month". Her inputs are the app's own Claude API `usage` logs and the founder's remark that the bill is around $300 a month. She has no usage and cost reports, so a headline dollar figure claims more than she knows.

With app-side logs or a user-reported bill total only, a savings ceiling is quoted as a percentage of the current bill. Dollars appear solely in a parenthetical of the form "(~ $Y at your reported $X/mo)". Her line becomes "up to 30% of the current bill (~ $90 at your reported $300/mo)". The percentage is the claim, and the dollar amount is arithmetic on the founder's own number. A dollar range labeled `measured` is reserved for usage and cost reports.